**`/fast on` in a Claude Code cloud session**

`/fast on`, typed inside a Claude Code cloud session, enables fast mode, the faster and higher-priced configuration for supported models.

```
/fast on
```

The setting lasts for that one session and is not stored as the user's default. At claude.ai/code in a browser, the model menu on the message box offers another way to switch fast mode on or off. That switch is shown when the plan includes fast mode and the chosen model supports it.